# Worked example: one MCP server after an update to Claude Code 2.1.346

Suppose a developer uses Claude Code in VS Code with an MCP server, a service that supplies tools to Claude. The server is configured with an `Authorization` header, and one of its tools runs in the background. After the update to 2.1.346, the developer meets these changes in order.

**Signing in.** The server asks the developer to open a sign-in page. Version 2.1.346 added VS Code support for MCP servers that ask the user to open a link, along with support for their forms in the panel's old look.

**Inspecting the configuration.** A helper script reads the output of `claude mcp get` to pick up the token. It now gets `[REDACTED]`, because the command hides secret header and environment values.

**A large result.** The background tool returns 80,000 characters. Results of background MCP tools over 50,000 characters are now saved to a file, so that they use less context, and this one is over the limit. A result of 30,000 characters would be under it. The tool itself can raise the limit with `anthropic/maxResultSizeChars`.

**A window reload.** Midway through a turn, the VS Code window reloads. The interrupted turn goes on in the mode it was sent in, where previously it went on in Manual.

**Watching usage.** The usage bars in VS Code now warn at the same percentages as claude.ai, so the developer sees warnings at matching thresholds in both places.